**Practice problems: auditing an eval harness for a Claude API app**

The harness is the code around the model call, and the grader turns each output into a score.

**Problem 1.** You feed the reference answers through the whole pipeline and they score 71%. What follows?

*Answer.* This is an oracle run: reference answers, or a variant that should score near 100%. It did not pass, so the harness or the grader is broken. Fix that before the first full pass.

**Problem 2.** In a classification eval, a stub that returns the same label for every case is graded as passing throughout. What does it show?

*Answer.* A constant answer is a null baseline, as are empty output and the majority class. A null that does not fail means the grader is too lenient. The null and oracle runs take minutes together and expose most wiring bugs before a full pass is spent.

**Problem 3.** Variant A ran in the morning and variant B in the afternoon. B shows more failures, many of them 429 and 529 responses that the harness never retried. Is B the weaker variant?

*Answer.* The data cannot say. Unretried 429s and 529s show up as spurious failures, and they can make one variant or one time of day look worse than it is.

**Problem 4.** To keep the eval self-contained, a colleague rewrote the application's API call inside the runner. The oracle passes and the null fails. Is anything still wrong?

*Answer.* Yes. The runner must invoke the application's real entry point. A re-implemented call silently measures a setup other than the one that ships.